**A late `deny` at `tool.call` in Claude Code mods**

`deny` returned from a Claude Code mod's `tool.call` hook after `next` has resolved withholds the tool's result from Claude. `next` passes the call down the chain to later mods and Claude Code's own behavior, so by then the call has already been handled. The timing separates this from a `deny` returned without calling `next`, which keeps the command from running.

```javascript
on('tool.call', { tool: 'Bash' }, async ($, e, next) => {
  await next(e)
  return { deny: 'the reason' }
})
```